At a furniture wholesaler, a sales manager volunteers to finish linking Salesforce with Claude now that the company's Salesforce admin has received the acceptance email and completed its instructions. She is a regular member of the Claude organization and asks whether she can do the rest herself.

She can't with that role. Enabling Salesforce in Claude, the Salesforce-built plugin for working with Salesforce data in Claude, involves choosing the installation preference in Salesforce Marketplace and configuring the Salesforce MCP connector under Organization settings > Connectors. Both tasks require Primary Owner or Owner access for the Claude organization, so she should hand them to someone who holds one of those roles. Afterward she can turn the plugin on as a member. It is in beta on all paid Claude plans for organizations Salesforce approves.